**Good news, I think: my fastest Claude API configuration landed just above the quality bar on our eval. That's a pass, right?**

Not yet, if it's within the noise. In a measured latency search the quality test cuts both ways: a narrow success is treated as cautiously as a narrow miss. Noise is the gap you measured between two side-by-side runs of your current setup on the same tasks.

When a configuration's point estimate sits within that noise of the bar, above or below, it gets another pass over the tasks before you call it passing or failing. If the extra pass moves it clear of the noise, call it accordingly. If it's still inside the noise afterwards, report it as undecided.